When a tool like Argo CD manages a Kubernetes deployment of self-hosted Claude Managed Agents, its automated sync can work against the egress gateway install by undoing changes and bringing stopped components back. Switch sync off beforehand. Turn it on again only after two conditions hold: everything runs, and the tool's source agrees with the deployed state. The install then begins by pushing the gateway's image, using the deployment's `PLATFORM`, `REGISTRY`, and `TAG` variables, under the name `cma-egress`:

```bash
docker buildx build --platform "$PLATFORM" -f kubernetes/egress/Dockerfile -t "$REGISTRY/cma-egress:$TAG" --push .
```